For connecting team messaging, Anthropic's Engineering plugin (in the knowledge-work-plugins GitHub repository) comes with a Slack MCP server already included. A team that uses Microsoft Teams will find it named as another option, since any MCP server in the same category works with the plugin. Both products fall under the category called Chat, which plugin files refer to with the placeholder `~~chat` rather than by product name.